**Cutting work into the right pieces**

Two attempts at dividing work among several Claude instances went badly for Kwame, who builds a mobile game's backend. The first time, he handed out one-line edits and the instances spent their effort coordinating. The second time, he assigned "rebuild matchmaking" and learned much later that the approach was wrong.

Both problems are about task size in Claude Code's agent teams, an experimental feature (disabled by default, enabled with `CLAUDE_CODE_EXPERIMENTAL_AGENT_TEAMS=1`) in which a lead session assigns tasks to teammate sessions. When tasks are too small, coordination overhead exceeds the benefit. When they are too large, teammates work too long without check-ins, which raises the risk of wasted effort. The right size is a self-contained unit with a clear deliverable, such as a function, a test file or a review. Kwame's next tasks are a rating function, its test file and a review of the queue code.